**Q: If a contact has logged in to our product and visited our docs, the Common Room plugin's guidance says that's all I need to know, correct?**

Not quite, since each of those signals comes with a follow-up check. The Contact Signals Interpretation Guide, part of the contact-research skill in the Common Room plugin, reads a product login as an active user and tells you to check frequency and recency: how often the contact logs in and how lately. It reads a documentation page visit as the contact researching a specific area, and it says to note which pages were visited. So the guide asks for the login pattern and the particular pages, beyond the bare fact that activity happened.